Automatic retries must be disabled for the token refresh request in Claude Platform Linked billing (beta), in the HTTP client and in every proxy along the path. The reason is that each refresh token works one time. A single repeat is tolerated within 30 seconds, so that an app can recover a response that it lost. If the same refresh token is sent again more than 30 seconds after its first use, the customer's connection (the record tying their Claude organization to your user profile) ends, and they must be linked again.